Everyone on a fintech team gets a linting plugin because the repository's `.claude/settings.json` enables it. One developer finds it distracting and wants it off for himself, without changing the shared file. His first try, a `false` in `~/.claude/settings.json`, did nothing.

In Claude Code, project settings rank above user settings, so a user-level `false` loses to the project's `true`. The file that ranks above the project is `.claude/settings.local.json`, which applies to him in this repository only. There he sets the plugin's id to `false` under `enabledPlugins`, using the same key the project file uses:

```json
{
  "enabledPlugins": {
    "<plugin-id>": false
  }
}
```

His teammates keep the plugin. A `--settings` value at launch or managed settings would still take precedence over his local entry.